At a farm equipment dealership, a parts-lookup agent built on Managed Agents keeps wandering onto unrelated sites and pulling in enormous manuals. So far the developer's only fix is a prompt line asking it to stick to manufacturer websites.

The web fetch tool, which retrieves webpages and PDFs, has real settings for this. In Managed Agents it is part of the agent toolset, on by default once the toolset is added, and its restrictions go on that toolset's `web_fetch` entry. Domain lists control which sites can be fetched, and `max_content_tokens` limits how many tokens fetched content consumes.

One rule applies to domain lists in Managed Agents: they must not contain paths. An entry can be `example.com`, but not `example.com/manuals`. A URL blocked by domain filtering produces the `url_not_allowed` error code. `max_uses`, `citations` and `cache_control` are not available there.